**Leftovers from a staging environment**

At the end of each quarter, a car-rental company wipes the staging setup for its booking assistant with `terraform destroy`. This time the command finished without errors, yet the assistant's saved test notes still existed. Weeks earlier, a tester had archived the collection of notes by hand.

That collection is a memory store, an `anthropic_beta_memory_store` in the Anthropic Terraform provider. Once someone archives a memory store outside Terraform, the provider stops managing it. A later `terraform destroy` succeeds, but the store and any documents still inside it stay where they are.

Terraform can't finish this cleanup, so use the API in two steps:

1. List memory stores with `include_archived` to find the archived store's ID.
2. Delete the store through the API, using that ID.